**The "requires remote managed settings to load" message**

`Your organization requires remote managed settings to load, but they could not be loaded.` is the text that identifies a failed server-managed settings fetch as the reason a Claude Code self-hosted session didn't start. It appears in Claude Code's last output, which you can read in the session or in the runner's log. It relates to `forceRemoteSettingsRefresh`, the managed setting that keeps a session from starting when that fetch fails. Self-hosted environments run cloud sessions on your own infrastructure and are in public beta on Team and Enterprise plans.